**When an RBAC role drops to zero Slack channels**

A role-based access control (RBAC) role can be assigned Slack channels that its holders may configure for Claude in Slack. If an org owner or admin removes the role's channel assignment row, the role goes back to granting no channels at all. The Compliance API activity feed shows which role it was through `role_id`, and how many (team, channel) pairs it held beforehand through `previous_channel_count`. This event is emitted with the type `ccr_role_channel_assignment_deleted`.